`marketing-claims-review` is a skill included in Product Legal, a plugin in the Claude marketplace. It reviews marketing copy and looks for claims that need substantiation, reframing or cutting. The plugin's listing says to use it when the user says things like "review this marketing copy", "check these claims" or "can we say this".